**We merged a config fix an hour ago and nothing has improved. Going by the On-Call Kit's deploy example, we just keep waiting, right?**

No, an hour is past the window. The example deploy-rollout triage reference in Anthropic's On-Call Kit (anthropics/oncall-kit) expects a grant or config fix to resolve the problem in about 30 minutes from merge, and a template fix to do so in one apply cycle, meaning one run of the automation that applies the template. If the window is blown, the reference treats the hypothesis as wrong. Triage then returns to the first checks with the receiver's log ruled in, so that log gets read. The figures are part of the file's fictional example content, which teams are told to replace.